**Q: I thought "context" in a Claude prompt just meant the data I pass in, like a name and a date. Is there more to it?**

There is. When you write a prompt for an app on Claude Platform, the context part tells Claude what the reply is for, where it goes, and who reads it. A prompt can carry a patient's name, date, time and treatment and still say nothing about any of that. Context answers what a colleague new to your app would ask: "Is this a text or an email? Who is it from? Does anyone check it before it goes out?" For a dental booking app, the context would state that the reminder is a text, which practice sends it, and that nobody reviews it before sending. Write these points as facts.